**Review checklist: a middle school social studies lesson**

A teacher looking over a grades 6–8 social studies lesson from Anthropic's `k12-lesson-plan-creation` skill (repository anthropics/k12-teacher-skills) can compare it with what the skill prescribes.

- **Background.** It should come as assigned reading or lecture notes that students can read and annotate independently.
- **Sources.** The band calls for more complex primary sources, such as letters, speeches, political cartoons and data, with students doing basic sourcing on their own.
- **Questions and terms.** Analysis questions are answered in writing, and disciplinary terms such as "corroborate," "perspective" and "contextualize" are emphasized.
- **Provenance.** Each reproduced source appears on a `source_card`, a block that includes an `origin` field. Where the excerpt paraphrases or composites period language instead of quoting one document verbatim, `origin` should read `"adapted from <publication>, <year>"` and the citation should name the collection. A page number is acceptable only on text quoted verbatim from that page, and each quotation should be credited to the document it actually comes from.
- **Exit ticket.** This closing task should be an evidence-based short constructed response of 1–2 paragraphs, which may take the form of a claim plus two pieces of evidence. The 9–12 version differs: it is a claim with cited evidence and reasoning that acknowledges complexity, sized to the minutes remaining.
- **Observation template.** Its layout follows the skill's `references/math.md` file, and the `fill_table` headers should be `[Student, Evidence of thinking, Instructional move]`.
- **Accompanying notes.** Beside the documents, Claude is told to say briefly which source collections likely have the recommended sources and to include any coherence flag about assumed prior knowledge.